Before rolling out a new workflow to the fixed income team, a head of trading technology wants to know two things: what data the futures-versus-cash analysis draws on, and where its understanding of the trade comes from.

For `/analyze-bond-basis`, a command in the partner-built LSEG Financial Analytics Plugin in Anthropic's anthropics/financial-services repository, the data comes from four kinds of LSEG tools: bond future pricing, bond pricing, yield curves and historical data. The command refers readers to the plugin's CONNECTORS.md file for the available tools.

The domain knowledge lives in a separate place. The command points to the `bond-futures-basis` skill, which covers basis mechanics and trading strategies. To review the workflow, the technology lead checks CONNECTORS.md for the tools and reads the `bond-futures-basis` skill for how the basis and its trades are treated.